A startup check in the launch script of a translation-memory tool aborts unless five variables are set. It fails every time on the API address, and the developer assumed the polling process would supply it.

With Claude Managed Agents (beta), `ant beta:worker poll --on-work` claims work and runs your spawn script, which starts one self-hosted sandbox per session. The poller sets four variables for the script:

- `ANTHROPIC_WORK_ID`
- `ANTHROPIC_ENVIRONMENT_ID`
- `ANTHROPIC_SESSION_ID`
- `ANTHROPIC_ENVIRONMENT_KEY`

`ANTHROPIC_BASE_URL` is different: it reaches the script only if you set it on the poller's host. The developer can either set it there or drop it from the required list. Although the script receives `ANTHROPIC_ENVIRONMENT_KEY`, that key should stay out of the sandbox, because it gives access to every session in the environment.